Prefix-based access is Anthropic's recommended way to share the Case bucket in Enterprise Frontier Safeguards (beta), which holds Safety Cases, Anthropic's requests to investigate messages. It keeps prompts and responses out of view for people who triage alerts. On Amazon S3 it looks like this:

| Prefix | Triage | Reviewers |
| --- | --- | --- |
| `review-cases/` | Read | Read |
| `review-notices/` | Read | Read |
| `transcripts/flagged/` | None | Read |
| `review-responses/` | None | Write |